**Experienced with single agents, new to multiagent on Claude Managed Agents. How does the session budget behave once several threads are running?**

All threads draw on one shared budget, and per-thread caps don't exist. Each thread's consumption is priced at the list price of its own served model, and threads pause independently of each other.

The session-level status needs care. A pending tool ask outranks the cap, so when one thread is at `requires_action` and another is at `budget_reached`, the session reports `requires_action`. Answer that ask as you normally would. Settle events, the ones that resolve in-progress work such as `user.tool_confirmation` or `user.custom_tool_result`, are not blocked at the cap. The threads paused at the budget continue only after you change or remove it.